Sending the same identity provider JWT twice through Claude Platform's Workload Identity Federation fails on the second attempt if the token includes a `jti` claim and the issuer's default settings are in place. Anthropic treats the reused `jti` as a replay, because each value is good for one exchange per issuer. A JWT lacking that claim is not subject to this rule. The issuer setting behind the behavior is `check_jti`, which starts out enabled.